**The `source.type` value of a Claude image block**

`source.type` is the field inside an image content block that tells the Claude Messages API how the picture is being provided. It takes one of three values. With `base64`, the request itself contains the encoded image data. With `url`, the request gives a web address for the image. With `file`, the request refers to an image that was uploaded through the Files API. A single image block uses one of these values.